Students using a tutoring service complain that their conversations vanish from time to time. The developer, Tomás, traces each loss to a container restart or to the workload moving to another node. His service runs on the Claude Agent SDK.

The cause is where transcripts are kept. By default the SDK's `claude` CLI subprocess writes session transcripts to local disk, in `~/.claude/projects/`, or in `projects/` under `CLAUDE_CONFIG_DIR` when that variable is set. Those files do not survive a restart, a scale-down, or a move to a different node.

Session storage solves this. Tomás passes a `SessionStore` adapter, which persists transcripts across hosts. If one deployment serves several tenants, he should give each tenant its own storage location, for example a separate key prefix in the adapter. `CLAUDE.md` memory files and working-directory artifacts are separate kinds of state that also sit on local disk by default.